**First week on call and I'm seeing `cmek_key_unreachable`. Is our API key bad?**

The Claude Messages API is giving us 503 errors with that code, and I was about to generate new credentials.

**Answer:** That code is about a different kind of key. CMEK stands for customer-managed key, an encryption key your organization holds in AWS KMS, Google Cloud KMS or Azure Key Vault and attaches to a Claude Platform workspace. A 503 with the code `cmek_key_unreachable` means the key management service holding that key can't be reached. The fix is to restore access to that service, and the failed Messages API requests can be retried. Organizations get CMEK through Enterprise Frontier Safeguards (in beta) or Enterprise Data Controls.